Where does trust in a signing key come from when you verify the Access Transparency transparency log, a beta feature of Claude Platform? With Anthropic's verifier, the API does not get to name the key. One or more keys from the published fingerprint list are fixed inside each build, so picking up a rotated key is done by installing a different build. On the date Anthropic switches keys, upgrade `axt-verify` to the release that includes the new one.